An administrator at a vocational school keeps the list of package sources on her classroom Ubuntu machines short and fixed. She wants the Claude desktop app on them, but she doesn't want the installer adding a new source.

Claude Desktop on Linux (beta) allows this. The `.deb` normally registers Anthropic's apt repository when it installs. To prevent that, she creates the file `/etc/default/claude-desktop` first, before installing the package, with this line:

```
CLAUDE_DESKTOP_ADD_REPO="false"
```

The choice has a cost: with no repository registered, apt won't deliver new versions of Claude Desktop. To update a machine, she has to run the download command for the `.deb` again and reinstall it. She can also register Anthropic's apt repository later if she changes her mind.